In the severity scale of the `ip-clause-review` skill, part of Anthropic's claude-for-legal `ip-legal` plugin, 🔴 Critical means don't sign without fixing. Its examples are an assignment gap in a document that should have an assignment, an unlimited license where a narrow one was intended, and an exclusive grant where non-exclusive was intended. 🟠 High means push strongly and escalate if the other side won't move. It covers ambiguous scope, a missing moral rights waiver in a moral rights jurisdiction, missing further assurances, and a narrow indemnity.